**Could a retry leave two copies of a credential in a Claude Tag Bundle?**

It won't, in the case where the Claude Tag API (beta, Claude Enterprise only) reports that the credential may or may not have been stored. Resending the add request adds no duplicate. If the resend meets `credential_already_exists` (`409`), the existing credential is usually the one your first request added, and nothing more is needed. The uncertain outcome itself arrives as a `503` with the code `create_outcome_unknown`.